# Portfolio Platform and Custodian Compared

The `portfolio-rebalance-review` skill in Anthropic's Claude for Financial Advisors plugin reads from two kinds of system. The portfolio platform is Orion Connect, Addepar or Envestnet/Tamarac, and the skill's description assigns performance to it. The custodian is Schwab, which the description names for holdings and tax lots. The table sets what Step 1 of the skill asks the platform for beside what the skill says a custodian covers.

| Data | Step 1 query to the portfolio platform | Custodian such as Schwab |
|---|---|---|
| Accounts | Registrations (taxable, IRA, Roth, 401k, trust) and market values | Covers registrations |
| Holdings | Quantity, market value, cost basis, unrealized gain/loss | Covers holdings, cost basis and tax lots |
| Performance | QTD/YTD/1yr/3yr versus the assigned benchmark, net of fees | Covers neither performance nor benchmarks |
| Targets | Assigned model/target allocation and cash balances | Does not cover model/target allocations |
| Recent flows | Contributions, distributions, RMD status | Covers recent flows; reports distributions but not RMD status |

RMD stands for required minimum distribution. The skill states that RMD status comes from the advisor or a manual source.

Which system holds a given piece of data depends on the firm, so Claude has to establish what is actually connected. The skill's method is to look for each platform's tools by the platform's own name, with no guessing at tool-name prefixes.

The data gathered here feeds the skill's later work: analyzing allocation drift against the IPS (investment policy statement) or model portfolio, mapping to a model portfolio, preparing a rebalance with tax-aware opportunities to consider, and writing a rebalance rationale memo for the compliance file.